**Finding an authorization server's endpoints and capabilities in MCP**

To get access tokens for a protected Model Context Protocol (MCP) server, a client needs to know which authorization servers are associated with it and what endpoints and capabilities they offer. The first answer is published by the MCP server in OAuth 2.0 Protected Resource Metadata, and the client obtains the second through authorization server metadata discovery. Version 2026-07-28 of the MCP specification sets mandatory, normative requirements for this process under the name Authorization Server Discovery.